**Worked example: one finding through Claude's find-and-fix loop**

Anthropic's cybersecurity solutions page says Claude runs threat modeling, discovery, verification, triage, and patching as one continuous loop on a codebase. To illustrate the stages, take this finding from the page's sample Claude Security scan of `acme-corp/hookrelay`:

```
CRITICAL
Path traversal in export file download endpoint
app/routes/exports.py:39 · Path traversal
```

*Threat modeling.* Claude derives a threat model from the codebase and past vulnerabilities, which gives scanning a map to work from.

*Discovery.* Reading the source, Claude reasons about reachability and exploitability and flags line 39.

*Verification.* Claude reads the surrounding code to confirm that the flaw is exploitable.

*Triage.* Findings are deduplicated by root cause and ranked by precondition and impact.

*Patching.* Claude traces the root cause, locates sibling call sites with the same flaw, and writes a minimal diff with a regression test for the team to review.

Because context carries across every stage, the path traversal finding arrives at the patch with its full history. Anthropic says Claude Opus sustains the long workflows that continuous defense requires, and it also credits Opus with careful code reading and an understanding of real risks. For a customer result, the same page points to a story stating that Cogent resolves security threats 97% faster with Claude.